At least one year separates launch from retirement for the Opus model that came out on February 5, 2026. Its retirement cannot fall before February 5, 2027, and it may fall later. That model is Claude Opus 4.6 (`claude-opus-4-6` on the Claude API). Applications can keep calling it today, because its status is Active (legacy), which describes a model that still works but is no longer the current one in the Opus line.